**Q: What do "modern" and "legacy" mean for MCP stdio compatibility?**

In the backward-compatibility rules of the stdio transport in MCP specification 2026-07-28, the terms describe two eras of protocol versions. Modern versions use per-request metadata. Over stdio, the protocol version, per-request capabilities and optional client identity travel in `_meta.io.modelcontextprotocol/*` fields inside the JSON-RPC message body. A legacy version is one that requires an `initialize` handshake. A client that supports both kinds SHOULD send `server/discover` before any other request to find out which kind of server it launched, and it uses `initialize` only when the probe shows the server is legacy.